# How to enumerate Artifacts with the Claude Compliance API

`GET /v1/compliance/apps/code/artifacts` (List Code Artifacts) returns the Artifacts owned by organizations under your parent organization, one page at a time, sorted by identifier. These steps use Python with plain HTTP requests.

1. **Choose a page size.** `limit` accepts 1 to 100 and defaults to 20.
2. **Narrow the scope if needed.** `organization_ids[]` takes up to 500 IDs in `org_...` or UUID form, which `GET /v1/compliance/organizations` enumerates. `user_ids[]` takes up to 200 owner IDs, which `GET /v1/compliance/organizations/{org_uuid}/users` enumerates.
3. **Follow the cursor.** Send each response's `next_page` value back unchanged as `page`. The token is opaque and its format may change without notice, so do not parse it.
4. **Stop only when `next_page` is absent.** A short or empty page does not signal the end. `has_more` reports whether `next_page` is set, and it can be true even when the following page turns out to be empty.

```python
import os
import requests

url = "https://api.anthropic.com/v1/compliance/apps/code/artifacts"
headers = {
    "anthropic-version": "2026-10-21",
    "Authorization": f"Bearer {os.environ['ANTHROPIC_COMPLIANCE_API_KEY']}",
}
params = {"limit": 100}
artifacts = []

while True:
    body = requests.get(url, headers=headers, params=params).json()
    artifacts.extend(body["data"])
    if body.get("next_page") is None:
        break
    params["page"] = body["next_page"]
```

5. **Repeat the run if people were publishing during it.** The order follows identifiers and ignores creation time. An Artifact published mid-export may therefore sort ahead of the position that the cursor has already reached, and that run omits it. For an export that is complete at a point in time, enumerate again after publishing has quieted down.